**Q: I'm writing up our architecture notes and assumed Anthropic's retention terms describe our Claude traffic on `bedrock-mantle`. Is that the right reference?**

Cite AWS instead. Amazon Bedrock governs data handling for Claude in Amazon Bedrock, and that includes data retention. The details are in AWS's "Data protection in Amazon Bedrock" page at https://docs.aws.amazon.com/bedrock/latest/userguide/data-protection.html.

This fits how the service runs. Claude in Amazon Bedrock serves the Messages API on the `bedrock-mantle` endpoint from AWS-managed infrastructure with zero operator access, meaning that Anthropic personnel have no access to the inference infrastructure. Claude Platform on AWS is a different, Anthropic-operated offering, so make sure your notes name the one you use.